**Q: What's the "2 of 5" on my Claude Code permission prompt?**

It's a count of stacked permission requests. Claude Code 2.1.286, released September 30, 2026, added a count such as "2 of 5" to the permission prompt for the case where several permission requests stack up. It tells you that the prompt in front of you is one of a group, here five requests, so more than one answer is needed from you. The numbers depend on how many requests have piled up, and "2 of 5" is only one example of the format.